Darnell coaches junior staff who send first-contact messages to prospects. A few of them write notes that get replies, and the rest do not. He wants the whole group's drafts to start closer to the level of the best writers, not merely to go out faster.

Cyera's approach is described in Anthropic's September 15, 2026 article "Building an AI-native revenue organization." According to the article, 88% of Cyera's roughly 1,500 employees used Claude weekly. Its BDRs (business development representatives) drafted outreach with a skill that had been built using the top performers' best work. Anthropic called this "a quality improvement as much as a time saving." The pattern Darnell could borrow is to collect his strongest writers' best messages, build a skill from them, and have the team draft outreach with it.